**Chatamatic: a briefing on the Claude marketplace plugin**

Chatamatic is a plugin listed on the Claude marketplace at claude.com/marketplace/plugins/chatamatic, where it is offered with an "Add to Claude" link. According to its listing, the plugin lets a user set up comment-to-DM campaigns from their AI. The listing names five platforms for these campaigns: Instagram, Facebook, Threads, LinkedIn and WhatsApp.

*What a comment-to-DM campaign is.* DM stands for direct message, a message sent to one person. A comment-to-DM campaign ties a keyword to something the campaign owner wants to hand out. As the listing describes it, when someone comments or messages that keyword, Chatamatic sends them the owner's link, freebie or lead magnet. A lead magnet is a free item offered to attract prospective customers. The work is therefore divided in two: the owner sets the campaign up from their AI, and Chatamatic does the sending once a person uses the keyword.

*What comes with the plugin.* Two items appear under the listing's "What's included" heading. The first shares the plugin's name, Chatamatic, and connects to mcp.chatamatic.io. The second is named comment-to-dm, after the type of campaign that the plugin is built to create.